`inferenceAnthropicAwsApiKey`, shown as "AWS API key", is a string key in the managed configuration of Claude Desktop on 3P (third-party), available since version 19.9903.0. It holds a key generated in the AWS Console, under Claude Platform on AWS. Keys from the Claude Console do not work in this field. The setting is not available in the Admin Console.